"What did I agree to do after Tuesday's call, and what else can this thing help with?" The question comes from a volunteer coordinator at a food bank who has recently started keeping her meetings in Meeting.ai.

Both halves of it fall to `meeting-ai-overview`, one of the skills included in the Meeting.ai plugin in the Claude marketplace. The plugin's listing says this skill is used when a user asks what Meeting.ai can do. It also applies when the user asks about their meetings, notes, transcripts, action items, contacts, Drive files, exports, tags, sharing, or workspaces in Meeting.ai.

Her first question is about action items and her second is about what Meeting.ai can do, so she can put both to Claude. Later questions about a transcript, a tag, an export, or sharing belong to the same skill.